The `Me` context guide (`partner-built/common-room/references/me-context.md` in Anthropic's knowledge-work-plugins repository) belongs to the partner-built Common Room plugin. It tells Claude to always fetch the `Me` object, which represents the currently authenticated Common Room user, before running account research, prospecting, or any workflow that should be scoped to the user's territory.